**The user already got the answer, and the final reply is empty of text**

Consider a support agent on Claude Opus 5.6 equipped with a tool that sends messages to the user. The model calls the tool with its answer, the application returns the result, and the response that follows may have nothing textual in it. The request succeeded, yet code that assumes text is there has nothing to read. Confirm that a `text` block exists before accessing it.